**The `page_id` parent in the Notion API**

`page_id` is the Notion API parent type for an object that sits under a page. The reference in the notion-api skill, found in Anthropic's claude-tag-plugins repository, names two such objects: a sub-page and an inline database. A parent is the field recording where an object lives, and for these two cases it has this form:

```json
{"type": "page_id", "page_id": "..."}
```